# Design note: one download function for chat files and project files in the Claude Compliance API

**Scope.** This note describes a component that saves file content retrieved from the Claude Compliance API.

**Decision 1: use one route for both kinds of ID.** Files referenced in chat messages are fetched with `GET /v1/compliance/apps/chats/files/{claude_file_id}/content`. That endpoint also accepts the id of any `project_file` that a project's attachments endpoint returns, passed as `claude_file_id`. The component therefore has one download function and no branch on where the ID came from.

**Decision 2: do not assume an image's format.** What an image download contains depends on the file's creation date and on whether its original is available.

| Image file | What downloads | Embedded metadata such as location or Content Credentials |
|---|---|---|
| Created on or after December 15, 2026 (UTC), original available | The original file, in its own format | Included, if the file has any |
| Created before December 15, 2026 (UTC) | Usually a JPEG copy, possibly resized | Not present in the copy |
| Original unavailable | Usually a JPEG copy, possibly resized | Not present in the copy |

Because the last two rows describe the usual outcome and not a fixed rule, the creation date alone cannot settle the format. The component picks the file extension from the content it receives.

**Decision 3: record dimensions and metadata cautiously.** A JPEG copy may have been resized, so its width and height are not stored as the original's. Empty metadata fields on a JPEG copy are recorded as unknown, while an original delivered in its own format is read for whatever location or Content Credentials data it embeds.